The no-PHI record is Anthropic's record that an organization doesn't process protected health information (PHI), and the beta Enterprise Frontier Safeguards (EFS) requires it on Claude Models on Google Cloud (Anthropic managed). Follow the Verification Portal's prompts if it asks about PHI. If it doesn't ask, have your Anthropic account team add the record. One exception applies: a company with both a Business Associate Agreement (BAA) with Anthropic and Legacy Zero Data Retention (ZDR) shouldn't confirm through either route that its current organization is free of PHI. That company uses EFS in a new organization.